# Code review: a Claude Code sign-in policy for managed machines

An administrator proposes this `managed-settings.json` for developers' laptops:

```json
{
  "forceLoginMethod": "claudeai",
  "forceLoginOrgUUID": "xxxxxxxx-xxxx-xxxx-xxxx-xxxxxxxxxxxx",
  "enforceAnthropicSignIn": true
}
```

**Comment 1, the first two keys: approved.** Pairing `forceLoginMethod` with `forceLoginOrgUUID` in managed settings is how Claude Code keeps developers' claude.ai logins inside a single organization.

**Comment 2, coverage of `forceLoginMethod`.** The rollout notes say every login path enforces the method, and that needs a correction. The restriction is applied by the VS Code extension, the Agent SDK, `claude setup-token`, and `/install-github-app`. The terminal's interactive login screen, which opens from `/login` or first-run onboarding, can pre-select the method without enforcing it.

**Comment 3, placement of `enforceAnthropicSignIn`.** A managed settings file is a valid home for this key, and there it applies even beneath server-managed settings. Some of these laptops also have an MDM policy, and on those machines the key belongs in that policy. Please drop the follow-up idea of moving it to server-managed settings. Claude Code ignores the key there, in the HKCU registry, and in policy helper output.

**Comment 4, effects to confirm.** The key needs Claude Code v2.1.329 or later. Once on, it requires a claude.ai login on Anthropic's API or an Enterprise Admin Console sign-in. This file lists the organization in `forceLoginOrgUUID` (`allowedAdminConsoleOrgUUIDs` would also work), so Enterprise Admin Console sign-ins qualify as long as `policyHelper` stays unset. Check whether anyone runs Claude Desktop sessions on a cloud provider or gateway, because `enforceAnthropicSignIn` stops those sessions too.